An insurance-quoting team operates a self-hosted Claude Managed Agents server. A developer needs to adjust one detail of a model that the server already knows and to register another model ID that it doesn't. He worries that touching the known model means retyping all of its properties.

Both jobs belong to `models.settings`, which holds changes to the server's built-in model catalog. Entries are keyed by model ID, and each one either modifies a catalog model or adds a new one. The setting has no default and no environment variable, so it lives only in the YAML settings file.

Retyping is unnecessary. When the model is already in the catalog, each field that the entry omits keeps its built-in value, so an entry can contain just one field, such as `max_tokens`.